**Who exactly becomes read-only: the humans or the automation?** *The claude.ai label says "API / Terraform read-only mode," which reads to me as "the API can only read now."*

The humans. That label is easy to misread, but the setting puts no limit on the Claude Tag API or on Terraform. It turns on Claude Tag read-only mode, under which claude.ai and Slack refuse most changes that people make to Claude Tag by hand, such as turning Claude on or off in a channel.

Automation sees no difference: each Claude Tag API endpoint gives the same response with the mode on as with it off. The API is in beta and available only to Claude Enterprise organizations.